**Code review question: a teammate kept our authentication library for Sign in with Claude but wrote the code-for-token exchange by hand. It logs people in fine. Anything I should flag before approving?**

Ask who is verifying things now. Once an app substitutes its own token request, the library might stop running two sets of checks: comparing `state` and `iss` when the callback arrives, and validating the ID token, signature included. A successful login doesn't prove that either check ran. NextAuth.js v4 is a known case that skips them.

When the library skips them, your own code has to check `state` and `iss` before sending the code to `auth.claude.com`, and validate the ID token before creating or linking an account. Signing in with Claude is a Beta Service, so its behavior can change.